# How Claude Code derives a plugin's version

For a plugin in a marketplace that was added by source, Claude Code chooses its versioning rule from the `source` type in the plugin's marketplace entry. One rule covers `command` sources, and another covers all the remaining types.

## All source types except `command`

Three candidates are tried in turn. The `version` field of the plugin's manifest wins if present. Failing that, the `version` field of the marketplace entry applies. With neither set, the source type supplies the value:

| Source type | Fallback version |
| :- | :- |
| `github`, `url` | Source commit SHA, cut to 12 characters |
| `git-subdir` | The same 12-character SHA, plus a hash of the subdirectory path |
| Relative path in a Git-hosted marketplace | Commit SHA of the installed directory |
| `archive` | SHA-256 digest, cut to 12 characters |
| `npm` | `unknown` |
| Local directory, where neither the plugin directory nor its marketplace is a git repository | `unknown` |

The digest for an `archive` plugin is the `sha256` pin from the marketplace entry. An entry with no pin gets the digest of the file that was downloaded.

A repository that merely surrounds the install path doesn't count. If you keep `~/.claude` under git, Claude Code doesn't use that repository's commit as a plugin's version.

## `command` sources

Here the version always reflects what the command produced. It is a 12-character hash when the manifest has no version, and `<manifest version>-<hash>` when it has one. A `version` in the marketplace entry has no effect on a `command` source.